The path-to-file import syntax lets you break a long CLAUDE.md, the guidance file Claude Code loads at launch, into separate pieces. Each import is an @ followed by the path of the file to include:

```
@.claude/conventions/code-style.md
@.claude/conventions/testing.md
@.claude/conventions/workflow.md
```

With lines like these, CLAUDE.md points to other files and is no longer one wall of text. Imports are an organizing tool only: the imported files still load up front, so the context Claude reads does not get smaller.